**Showing a time beside assistant messages in the TypeScript Agent SDK**

An interface that labels each reply with a time can use the moment its content finished generating, which the TypeScript Agent SDK supplies in ISO 8601 form. Several assistant messages from one API turn may share a `message.id` and still have separate times. The reading is taken from the producing machine's clock, which makes it suitable for display but not for sorting. When it is missing, substitute your own receive time. The value is the optional `timestamp` field of `SDKAssistantMessage`.

```typescript
const receivedAt = new Date().toISOString();
if (message.type === "assistant") console.log(message.timestamp ?? receivedAt);
```